Checking which models are listed and then trying one out can be done entirely in a shell with the Anthropic CLI (`ant`). The listing comes from `ant models list`. For the trial, you need a model such as `claude-opus-5-6`, a `--max-tokens` value such as 1024, and a user message, all passed as flags to `ant messages create`:

```sh
ant messages create --model claude-opus-5-6 --max-tokens 1024 --message '{role: user, content: "Hello"}'
```